Who signs, in what order, who must approve first, and who gets a copy: these questions have to be answered before a document is routed for e-signature. Anthropic's legal plugin has Claude collect signers' names, emails and titles, a sequential or parallel order, any internal approval needed before the counterparty signs, and the CC recipients for the executed document. This happens in the signing-configuration step of /signature-request, in the anthropics/knowledge-work-plugins repository.